The Activity Feed in Anthropic's Compliance API does not record each time that the Security posture page, where an organization keeps attestations for its security controls, is turned off or on. Some of these switches pass without an activity. For that reason, a detection rule that watches the feed should not be relied on to detect the page being turned off or turned on.